**Can I use the callback's `state` as the key to find my pending sign-in?**

*For Sign in with Claude, I save each pending login in a table keyed by `state`. When the callback arrives, I fetch the row using the `state` in the URL. If a row exists, it matches, right?*

That design has a hole. `state` is the random value your back end creates when it sends the user to `auth.claude.com`. If you find the stored copy by using the callback's own `state`, a forwarded link can sign your user in as somebody else.

Keep the value with the browser session that started the sign-in, read it from that session, and compare. In this Python check, `stored` comes from the session and `params` holds the callback's query parameters:

```python
import secrets

if not secrets.compare_digest(
    params.get("state", "").encode(), stored["state"].encode()
):
    raise ValueError("state does not match")  # redirect to your error page
```

Sign in with Claude is in beta.